**`Tools` field on `MessageNewParams` in Go: what type goes in there?**

It holds a slice of `anthropic.ToolUnionParam`. In the Claude Go SDK (`github.com/anthropics/anthropic-sdk-go/v2`), your tool definition is an `anthropic.ToolParam`, and that value can't sit in the `Tools` slice by itself. Wrap it in the union type by setting the `OfTool` field to a pointer to your definition, then pass the resulting slice in the request to the Claude Messages API. Note the `&`, since `OfTool` takes the address of the `ToolParam`.

```go
// addTool is an anthropic.ToolParam defined earlier
tools := []anthropic.ToolUnionParam{{OfTool: &addTool}}

params := anthropic.MessageNewParams{
    Model:     "claude-opus-5-6",
    MaxTokens: 16000,
    Messages:  messages,
    Tools:     tools,
}
```